**`failIfUnavailable` in the TypeScript Agent SDK**

`failIfUnavailable` is a boolean field of `SandboxSettings`, the type of the `sandbox` option of `query()` in the TypeScript Agent SDK. It decides what happens when `enabled` is `true` but the sandbox fails its startup check. With the default value, `true`, the session stops at startup. With `false`, execution falls back to running unsandboxed and a warning goes to stderr.

```typescript
options: {
  sandbox: { enabled: true, failIfUnavailable: false }
}
```